**Q: Since transcripts belong to sessions, I figured the ZDR and HIPAA status for Managed Agents only touches `/v1/sessions`. Are agents and environments outside it?**

They're inside it. The data handling terms for Claude Managed Agents (beta) apply to three endpoints:

- `/v1/agents`
- `/v1/sessions`
- `/v1/environments`

For all three, the status is the same. They are not eligible for HIPAA, a rule that spans all Managed Agents sub-features. They are also not eligible for zero data retention (ZDR), with the exception of self-hosted Managed Agents under Legacy ZDR.

You're right that sessions are stateful resources and that their transcripts persist until you delete them. The terms simply reach further than sessions and include the agents and environments endpoints.